**I'm new to this. Our app uses Sonnet, and we'd like to offer Enterprise Frontier Safeguards to the businesses that use it. Which Sonnet versions work?**

On the Claude API and on Claude Models on Google Cloud (Anthropic managed), four Sonnet versions are supported: Claude Sonnet 5.6, Claude Sonnet 5.5, Claude Sonnet 5 and Claude Sonnet 4.6. What you're describing is Enterprise Frontier Safeguards (EFS) for customer traffic. You serve Claude to your customers, and eligible ones get their safety data stored in a bucket that you or they hold. Support for these four models is in beta and runs through the Messages API. Your company also needs Anthropic's approval before it can offer EFS.